A channel manager in Claude Tag is an Enterprise role responsible for the setup of assigned Slack channels. The manager can create an access bundle for an assigned channel and edit its connections and plugins, but not its repositories, domains, or instructions. They can also edit the channel's own instructions and default model and, from the channel's `Configure` page, repositories that their own GitHub account is an admin of. Organization and workspace settings are read-only for them, and they can't pair a workspace.